**Input transformations in the beta Messages API**

A request to the beta Messages API (`POST /v1/messages`) can include thinking blocks from earlier turns, and the API runs binding checks on them. A binding check compares a block's origin (model, preceding conversation, organization or end user) with the current request. The optional response field `input_transformations` on the `BetaMessage` object reports the outcome. It lists changes the API made to the input before the model saw it, and also blocks that failed a check but were left unchanged. Each affected block gets one entry, in request order.

The field is opt-in through the header `anthropic-beta: thinking-binding-controls-2026-08-01`. When the header is present, models that support extended thinking always return the array, which is `[]` when there is nothing to report. Omitting the header turns off only the reporting: the API can still remove blocks.

Two entry types exist today, each with `type`, `path` and `reason` fields:

- `thinking_dropped` describes a `thinking`, `redacted_thinking` or `connector_text` block from `messages` that failed a binding check and was taken out of the prompt instead of being shown to the model.
- `thinking_mismatch_allowed` describes a `thinking` or `redacted_thinking` block that failed the conversation check yet reached the model, because that check is not enforced for this request. Its reason today is always `prefix_binding_mismatch`: either the conversation before the block differs from the one it was created in, or the block carries no record of one on a model that requires it.

More entry types may be added over time, and a client should ignore any `type` it does not recognize.